**Inspecting an inherited AWS KMS key: which Anthropic workspaces can use it?**

You have taken over an AWS KMS key that acts as the customer-managed encryption key (CMEK) for your organization on Claude Platform. Its key policy tells you how widely the key is shared.

**Read the policy.** Open the key in the AWS KMS console (https://console.aws.amazon.com/kms), click the **Key policy** tab, and click **Switch to policy view** if that option appears. Find the statement `AllowAnthropicCMEKCrypto`.

**Interpret the conditions.** A policy unchanged since CMEK setup lets all workspaces in the organization use the key. A policy that someone chose to limit has two conditions on the KMS encryption context, each with its own operator:

| Operator | Condition key | Holds |
|---|---|---|
| `StringEquals` | `kms:EncryptionContext:anthropic:org_uuid` | the Anthropic organization ID |
| `StringEqualsIfExists` | `kms:EncryptionContext:anthropic:compartment_uuid` | the compartment IDs of permitted workspaces |

**Match IDs to workspaces.** A compartment ID is the value that stands for a workspace in this policy. In the Claude Console, go to the Data retention page (https://platform.claude.com/data-controls/retention) and pick a workspace in the dropdown menu at the top. Its **Compartment ID** is shown under **Encryption key**. Repeat for each workspace and compare the values with the list in the policy.

**Change it if needed.** The workspace condition is optional, so an open policy is not a fault. To apply a limited policy, stay on the **Key policy** tab, click **Edit**, replace the JSON with your new key policy, and click **Save changes**. A key that already protects data needs one more statement besides the limited one.